The WisdomAI plugin in the Claude marketplace lists seven domain tools whose names begin with `list_`: `list_domains_v2`, `list_domain_entities`, `list_domain_knowledge`, `list_domain_metrics`, `list_domain_relationships`, `list_domain_synonym_sets` and `list_domain_tables`. Its tool list also includes five domain retrieval tools: `get_domain_entity`, `get_domain_knowledge`, `get_domain_metric`, `get_domain_synonym_set` and `get_domain_table_descriptions`. These twelve are half of the 24 tools on the WisdomAI listing.